When a patient disconnects their calendar in a dental clinic's booking chat, the slot search has to stop running immediately. Leila, the clinic's Ruby contractor, had put a flag inside the tool to make it refuse.

The Anthropic Ruby SDK's beta tool runner offers `#remove_tools`, which needs `betas: ["inline-tools-2026-09-15"]` on `client.beta.messages.tool_runner`. It takes one or more tools, or their names:

```ruby
runner.each_message do |message|
  runner.remove_tools("find_free_slots") if calendar.just_disconnected?
end
```

`calendar` is Leila's own object. A removed tool stops being run straight away, so a call the model has already made to it in the message being handled gets the "not found" error result. The tool stays removed until it is passed to `#add_tools` again, for instance when the patient reconnects. Server tools, such as `web_search`, differ: removing one only tells the model.